**Reference card: reading the error type in each Claude API SDK**

An HTTP error response from the Claude API has a numeric status and an error type, a short string that names the category of failure. The SDKs copy that string onto the error object. Each subclass of `APIStatusError`, the Python and Ruby base class for non-2xx responses, exposes it, and other SDKs offer it through their own accessor. A handler can therefore sort failures by name without consulting the status code.

| SDK language | Accessor | Form |
|---|---|---|
| Python | `.type` | property |
| TypeScript | `.type` | property |
| Ruby | `.type` | property |
| PHP | `.type` | property |
| Java | `.errorType()` | method call |
| Go | `.Type()` | method call |

Four languages share one spelling, so the two exceptions deserve attention when code moves between them. Java has no `.type` property for this purpose, and the string comes from calling `.errorType()`. Go capitalizes the name and makes it a method. A Go handler can call `.Type()` in place of switching on the numeric `StatusCode` field.

The strings belong to the API, so they are the same whichever accessor returns them. Four examples, with their statuses:

- `"invalid_request_error"` (400): the request format or parameters are invalid.
- `"authentication_error"` (401): the API key is invalid or missing.
- `"rate_limit_error"` (429): too many requests were sent, or a monthly spend cap was reached.
- `"overloaded_error"` (529): the API is temporarily overloaded.

These four are a sample, and the API returns other types as well. A handler that compares against type names should keep a fallback branch for values it does not list.